An operations engineer, Sunniva, wants her agent to pull inventory from one system, compare it with open orders in another, and report only the shortfalls. Today both full datasets land in the conversation before the model can answer.

Programmatic tool calling, sometimes called "code mode", is the Model Context Protocol (MCP) client pattern for composing tool calls like these. The model does not call each tool directly. It writes code that calls the tools, that code executes in a sandboxed environment, and only the final result goes back to the model. For Sunniva, the comparison would happen in the sandbox and the model would see just the list of shortfalls.

The pattern makes more efficient use of MCP tools and resources, and it has a requirement: the client must implement a sandbox environment. She needs to plan for that work in her host application before adopting it.